An IT lead at a regional logistics firm supports staff who work in Claude Desktop on third-party (3P). A department head has asked her whether the tools for producing presentations and visual mockups have reached that version of the app yet, because his team wants to plan around them.

She can tell him they have. Anthropic's changelog announced that Design and Slides are now generally available in Claude Desktop on 3P. The two features let people make designs and slide decks with Claude. The changelog entry lists Desktop as the surface and IT and admins as the department it concerns, which matches her role: before the department head's team can use either feature, an admin turns it on for the organization's users in the Enterprise Admin Console.